**`read_console` came back empty in Claude's beta Messages API browser toolset, so that proves the page never logged anything, right?**

No, an empty result does not prove that. The `read_console` action returns console output, meaning log entries, errors and warnings, one line per entry, but only what has accumulated since the driver attached to the tab and since the last read. For a tab that predates the attach, an empty result does not mean there was no traffic. Output returned by an earlier read also falls outside the window of a later call. The input, `BetaBrowserReadConsoleInput`, has an optional `tab_id`.